A client that calls `server/discover` on a Model Context Protocol (MCP) server running revision `2026-07-28` can see in the result which optional extensions the server advertises. They appear as keys of `extensions` within `capabilities`, for example:

```json
{"capabilities": {"tools": {}, "extensions": {"io.modelcontextprotocol/tasks": {}}}}
```

This server declares `tools` and one extension with no extra settings. The key `io.modelcontextprotocol/tasks` is the identifier of the Tasks extension.